One of the VPC Service Controls ingress rules for a Claude Tag Google Cloud identity connection has to be open to `ANY_IDENTITY`: the rule that lets Claude exchange its token. It applies to the project containing the workload identity pool. Each pool's provider still decides which tokens to accept, so verify every provider in that project before adding the rule, or put Claude's pool in a project of its own. The API this rule covers is `sts.googleapis.com`.